**Installation by plugin tables (Enterprise Admin Console)**

**Installation by plugin** tables in a per-group permission policy change how single plugins install for that group, without copying their marketplace into the policy. Enter a plugin's name from `marketplace.json` and choose its level, such as **Required**. The other plugins keep their organization-wide level. Update every device to Claude Desktop 20.3155.0 or later first, because an earlier version adds no plugins from a marketplace that has such a level. The tables are part of the Enterprise Admin Console for Claude Desktop 3P.